Every flag on a reviewed privilege log goes to an attorney before production, under a rule worded this way: "This is first pass. Attorney reviews every flag. No exceptions." The flags come from sorting each entry into one of three groups (obviously privileged, obviously not privileged, needs attorney review) and recording the reason for each flag. The protocol and log format behind that sorting are read from `~/.claude/plugins/config/claude-for-legal/litigation-legal/CLAUDE.md`. These are the instructions that the privilege-log-review skill in Anthropic's claude-for-legal litigation-legal plugin gives to Claude.